**Changing visibility with the keyboard**

Noor is a product designer who uses Claude Code for prototypes and would rather not hand-edit JSON. She wants Claude to stop seeing one of the project's saved routines, while still being able to pick it from the slash menu herself.

The `/skills` menu writes the `skillOverrides` setting, which controls skill visibility, on her behalf:

1. Type `/skills` and highlight the skill.
2. Press `Space` to cycle through its states.
3. Press `Esc` to save to `.claude/settings.local.json`.

The state Noor wants is `"user-invocable-only"`, which hides the skill from Claude and keeps it in the `/` menu. The menu shows it under the shorter label `user-only`, so that is where she stops. Skills from marketplace-installed plugins aren't affected by `skillOverrides` and are managed through `/plugin`.